Picking a Sonnet model for a chat interface that shows progress during long reasoning? On the Amazon Bedrock `bedrock-runtime` endpoint, Claude Sonnet 5, 5.5 and 5.6 are listed with no header warning. Claude Sonnet 4.6 is listed too, yet it might refuse the `thinking-display-titles-2026-12-01` beta header with a 400 error, in which case the fix is dropping the header and choosing a different display value. The Messages API feature in question is thinking titles, currently in beta.